**My cleanup job archives old workspaces, and one of them uses External Storage. Does that matter for authentication?**

It does. Archiving a workspace that has External Storage attached is a *sensitive action* in the Admin API for Claude Console organizations, one of the requests that change where data is stored or how it's protected:

```
POST /v1/organizations/workspaces/{workspace_id}/archive
```

The requests that manage External Storage itself belong to the same group. In order, these create it, change it, and activate it:

```
POST /v1/organizations/external_storage
POST /v1/organizations/external_storage/{external_storage_id}
POST /v1/organizations/external_storage/{external_storage_id}/activate
```

Give your cleanup job an access token with the `org:admin` scope for that archive call. An API key can't perform sensitive actions by default.